A log that labels each step Claude took in the sandbox can read the `name` field of every `server_tool_use` block in a Claude API response. Shell commands appear as `bash_code_execution`. Steps that view, create, or edit a file, including writing code, appear as `text_editor_code_execution`. You declare neither one yourself; Claude gains both automatically from a single tool entry, the code execution tool:

```json
{"type": "code_execution_20250825", "name": "code_execution"}
```